`items` is the read-only list returned by `anthropic_beta_tunnel_certificates`, a data source in the Anthropic Terraform provider. Each entry describes one certificate through six attributes, all of them read-only strings: `id`, `tunnel_id`, `fingerprint`, `created_at`, `expires_at` and `archived_at`. A configuration can reference any of them but cannot set them.

```hcl
data "anthropic_beta_tunnel_certificates" "example" {
  tunnel_id = "tnl_..."
}

output "first_fingerprint" {
  value = data.anthropic_beta_tunnel_certificates.example.items[0].fingerprint
}
```